A budgeting assistant's free plan should allow five consultations with the stronger model per chat. The developer set `max_uses` to 5 and found long chats going well past that number.

On the advisor tool (beta on the Claude Messages API, header `advisor-tool-2026-03-01`), where an executor model consults an advisor model, `max_uses` limits a single turn. No built-in cap covers a whole conversation. The application has to count advisor calls itself and, on reaching five, leave the advisor tool out of the `tools` array. Earlier `advisor_tool_result` blocks can stay in the history. The advisor beta header is still sent, and no advisor call may be pending at removal.

Histories with thinking blocks need extra care. In that case the request can get a 400 error unless `thinking.block_binding.prefix_mismatch_behavior` is `"drop_block"`, a beta setting that requires the `thinking-binding-controls-2026-08-01` header.